A maintenance engineer patched the main file of a Zoom-based kiosk program on Windows after the compiler complained about an unknown integer type, yet the same complaint keeps coming back. He wants to know where else the patch belongs.

The Zoom plugin for Claude, a partner-built plugin in anthropics/knowledge-work-plugins, has a Windows build-errors guide that answers this. The Zoom Windows SDK headers use `uint32_t` without including `<cstdint>`, so the guide says to add `#include <cstdint>` right after `#include <windows.h>` and before any SDK header. It requires the line in all `.h` files that include SDK headers, and also in `main.cpp` or any `.cpp` file that includes SDK headers directly. Fixing only the main file leaves the listener headers uncovered. The guide's example header reads:

```cpp
// YourListener.h
#pragma once
#include <windows.h>
#include <cstdint>  // CRITICAL: Must come before SDK headers!
#include <auth_service_interface.h>
```